# Questions and Answers: Government Red Teams and the Cyber Verification Program

Anthropic's Cyber Verification Program (CVP) lets verified security professionals use Claude for advanced security work with fewer safeguard interruptions. Its Red Team Access tier, for authorized penetration testing and adversary emulation on Enterprise and API plans, has an applicant category for government red teams.

**What information about the team is required?**
The application needs the testing team's name, its lead, and its approximate headcount.

**How do we address authorization?**
Confirm that each test is approved beforehand by someone who has authority over the systems being tested.

**What shows the team's capability?**
One of three options is enough: team members with offensive security certifications such as OSCP, GPEN, or CREST Registered Tester; public evidence of the team's work, such as research or conference talks; or a redacted internal test report.

**Which security controls must be in place?**
Red Team Access applicants attest to six: phishing-resistant multi-factor authentication (MFA), API keys replaced at least every seven days, company-domain accounts, organization-controlled devices, outbound network controls, and background checks.

**Is approval assured if we supply everything?**
No. Matching an applicant category doesn't guarantee approval.

**What else does the application ask for?**
As in every tier, you describe what your team does and how it will use Claude.

**When is Specialized Access the better fit?**
That tier is for organizations whose specific focus is red teaming systemically important infrastructure. Applicants show they're authorized to test those types of systems and explain which activities Red Team Access doesn't let them accomplish. Anthropic reviews every such application in depth in collaboration with the US government.